After a marathon debugging session, Mei wants to know exactly what Claude Code retained when it boiled the conversation down, and she wants a copy saved to disk each time. A PostCompact hook, the handler Claude Code runs after compacting, receives that text directly. Its input adds two fields to the common ones: `trigger` and `compact_summary`, the latter holding the conversation summary the compact operation produced.

```json
{
  "session_id": "abc123",
  "transcript_path": "/Users/.../.claude/projects/.../00893aaf-19fa-41d2-8238-13269b9b3ca0.jsonl",
  "cwd": "/Users/...",
  "hook_event_name": "PostCompact",
  "trigger": "manual",
  "compact_summary": "Summary of the compacted conversation..."
}
```

Because a command hook gets this JSON on stdin, a command such as `jq -r '.compact_summary' >> summaries.log` appends each summary to a file. Mei can also read `trigger` to label the entry. The hook can record the summary, but it has no decision control.